Precisely defined tasks, backed by definitions, structured domain knowledge and hard boundaries between what to resolve and what to escalate, led to better results from Claude at one financial research startup. Its CTO, John McRaven, contrasts prompt engineering, which optimizes a call, with content engineering, which optimizes the system around it. "In finance, the model can't be the whole system," he said, describing the model as one pipeline stage that is handed exactly what it needs. The startup is Kepler, which ran Opus 4.7 and Sonnet 4.6 in its pipeline when Anthropic profiled it in April 2026.